Zoom RTMS delivers live meeting media from the Zoom RTMS backend to a developer's server through a two-phase WebSocket design. According to the RTMS connection architecture reference in the Zoom plugin for Claude, found in the partner-built folder of the GitHub repository anthropics/knowledge-work-plugins, the design separates the control plane from the data plane. The control plane is a signaling WebSocket connected to the Signaling Server. The data plane is a media WebSocket connected to the Media Server.